**Bringing up servers alone so that agents can be paused again**

To pause agents again before any sandbox starts, a restored self-hosted Claude Managed Agents deployment should come up with its servers and nothing else. A deployment whose encryption key was rotated after the backup needs both keys supplied to the server ahead of that start. Reaching this state means leaving the database restore procedure early, just before the step titled "Start the old server".